Six new hires start on Monday at the lender where Tobias is the systems administrator. Three are loan officers and three are support staff. Each needs an account and a branch, and the loan officers need their state licenses recorded. He would rather describe the changes than click through console screens one by one.

nCino Mortgage Admin MCP, a plugin in the Claude marketplace, lets administrators do this work through conversation with Claude. It covers four kinds of task: onboarding loan officers and team members, adding and updating state licenses, assigning people to branches and regions, and restructuring the org. Tobias can tell Claude whom to onboard, which state license to add for each loan officer, and which branch or region each person joins, with the conversation taking the place of the console.